**An annotated `values.yaml` excerpt: pulling Claude Enterprise MCP tunnel images from your own registry**

The excerpt below comes from a Helm install of the MCP tunnel stack in Claude Enterprise whose images were copied to a registry that the team runs. The repository paths are placeholders.

```yaml
gateway:
  image:
    repository: registry.example.com/tunnel/proxy
tunnel:
  client:
    image:
      repository: registry.example.com/tunnel/client
```

**What happened before this file was edited.** Editing values is the last of three steps. The team first verified the release at its public addresses, before copying anything. It then copied the release by digest with `crane copy`, and any other tool that leaves the digest unchanged would have served.

**What the excerpt sets.** Each of the two image blocks, `gateway.image` and `tunnel.client.image`, receives a `repository` value. The same file also names the team's pull Secret under `imagePullSecrets`, which isn't shown here. Those are the Helm settings. A Docker Compose deployment does the equivalent job with two variables in `.env`: `PROXY_IMAGE` and `TUNNEL_CLIENT_IMAGE`.

**What the excerpt omits.** Neither block has a `digest` key, and that is deliberate. With `repository` alone, the digests that ship in the chart apply to the copies. One kind of image breaks the pattern: an image that you built yourself to add a forward proxy's certificate authority (CA) needs `digest` set next to `repository`.

**What the excerpt commits the team to.** New images must reach the team's registry ahead of every upgrade, so the copy step recurs with each release. Had the team built forward proxy images, it would also have to rebuild them on the new release and pin the resulting digests, since upgrading doesn't change a digest that you pinned.